While writing a thin API gateway for a veterinary-clinic scheduling assistant, a developer stores access rules in a lookup that allows exactly one endpoint per right. Entries keep overwriting each other.

The one-to-one assumption doesn't match Claude Models on Google Cloud (Anthropic managed). It defines 74 Google Cloud IAM permissions that authorize 118 routes. Every route needs one permission, but a permission can cover several routes. `skills.get` alone authorizes four:

```http
GET /v1/skills/{skill_id}
GET /v1/skills/{skill_id}/versions
GET /v1/skills/{skill_id}/versions/{version}
GET /v1/skills/{skill_id}/versions/{version}/content
```

Keying the lookup by method and route, with the permission as the value, removes the collisions. One caveat remains: some of the 118 routes might not be available to a particular organization. The developer checks feature support for the clinic's organization before exposing a route through the gateway.